# Worked example: reading an MCP `ListToolsResult`

The object below is the example `tools/list` result from the Model Context Protocol (MCP) 2026-07-28 schema. It lists one tool and adds a pagination cursor and two cache hints.

```json
{
  "resultType": "complete",
  "tools": [
    {
      "name": "get_weather",
      "title": "Weather Information Provider",
      "description": "Get current weather information for a location",
      "inputSchema": {
        "type": "object",
        "properties": {
          "location": {
            "type": "string",
            "description": "City name or zip code"
          }
        },
        "required": ["location"]
      },
      "icons": [
        {
          "src": "https://example.com/weather-icon.png",
          "mimeType": "image/png",
          "sizes": ["48x48"]
        }
      ]
    }
  ],
  "nextCursor": "next-page-cursor",
  "ttlMs": 300000,
  "cacheScope": "public"
}
```

**What does the server offer?** This page of results holds `get_weather`, whose input schema requires one string, `location`.

**Is the list finished?** Not necessarily. `nextCursor` is optional, and its presence signals that more results may be available. The value marks the pagination position after the last returned result. It is an opaque token, so the client draws no meaning from the text `"next-page-cursor"`.

**For how long may the client keep it?** `ttlMs` is the server's hint about how many milliseconds the client MAY cache the response before fetching it again, much like max-age in HTTP `Cache-Control`. Here 300000 milliseconds comes to five minutes.

**Can a caching proxy hand this copy to someone else?** Yes. A `cacheScope` of `"public"` declares that the response holds no user-specific data. Any client or intermediary, a shared gateway included, MAY cache it and serve it across authorization contexts.